**Decision Guide: Which Notion Cookbook Skill Fits the Task?**

The Notion plugin for Claude Code ships with four specialized skills taken from the Notion Cookbook. Their names are Knowledge Capture, Meeting Intelligence, Research Documentation, and Spec to Implementation. The plugin's listing in the Claude marketplace assigns each one a purpose, so the choice depends on what material you are starting from.

| If you have... | and want to... | the matching skill is |
|---|---|---|
| Information | organize it | Knowledge Capture |
| Meeting notes | process them | Meeting Intelligence |
| Research findings | give them structure | Research Documentation |
| A specification | turn it into actionable tasks | Spec to Implementation |

Two of the skills can look alike at first. Knowledge Capture is described broadly, as a way of organizing information, whereas Research Documentation is specifically about structuring research findings. Meeting Intelligence and Spec to Implementation are each tied to one type of input: notes from meetings in the first case, specifications in the second.

Some jobs can be handled by describing them to Claude. The listing notes that, in addition to using slash commands, users can ask Claude directly to search their Notion, to create documentation, to set up task tracking, or to record code changes in the team's knowledge base.